An old shipping API wants its key inside the JSON payload rather than in a header. A developer at a furniture retailer needs to know whether the secret he stored for his agent will be filled in at that spot.

The Claude API's Managed Agents beta reports this on the `environment_variable` vault credential, whose secret is substituted for a placeholder in outbound requests. In the response to POST `/v1/vaults/{vault_id}/credentials`, `auth.injection_location` says where the substitution happens, through two booleans. The `body` flag tells whether the placeholder is substituted in the request body, and the `header` flag tells whether it is substituted in request header values.

For the shipping API he needs `body` to be true:

```json
"injection_location": {"body": true, "header": false}
```

The create request accepts an optional `injection_location` object inside `auth`, with the same two booleans, each optional.